When a credential leaks on a research preview MCP tunnel in Claude Enterprise, the **Beta** badge does not tell you which steps to take. Look at the banner or token on the tunnel's page in claude.ai instead. You may need to handle up to three situations together: the Beta token itself could be exposed; a cluster, host, Owner's account, or Tunnels API key could be exposed; or something else could be. Working through every applicable one of these is the response for pages that show a **Beta token** or read "Use connect tokens for this tunnel".